**Any numbers on how much strict tool use helps?**

A Claude Academy demo recorded in September 2026 offers one comparison. At Meridian, a fictional engineering consultancy, 100 plain-language stamp requests went to Claude Haiku 4.5 (`claude-haiku-4-5`) with a tool named `queue_stamp_request`, and a Pydantic validator checked every tool call.

The same requests ran twice. With a handwritten schema and strict off, the validator rejected 79 of the 100. With the schema generated from the validator and `strict: true` set, it rejected none. Two things changed between the runs: the schema's pattern stated the allowed format, and strict made Claude Haiku 4.5 keep to it. Results may differ on newer models.